**Worked example: turning a support runbook into a custom Agent Skill**

A support team keeps a written procedure for triaging refund requests and wants to package it as an Agent Skill, a directory of instructions and optional resources that extends what Claude can do. The one file every Skill must contain is `SKILL.md`.

*Step 1: pick a name.* The first idea, `Claude_Refund_Helper`, breaks three rules. A Skill `name` allows only lowercase letters, numbers, and hyphens, which excludes the capitals and the underscores, and it cannot contain the reserved words `anthropic` or `claude`. The team settles on `refund-triage`.

*Step 2: write the description.* "Sorts refund requests" says what the Skill does but gives no trigger. A `description` has to state both the function and the occasion for using it.

*Step 3: assemble the file.* YAML frontmatter with the two required fields comes first, and a Markdown body follows:

```markdown
---
name: refund-triage
description: Sort refund requests into approve, escalate, or decline. Use when a ticket asks for a refund or disputes a charge.
---

# Refund Triage

## Instructions
1. Find the order date and the reason given.
2. Compare them with the refund rules.
3. Output one category and a short reason.

## Examples
A ticket reporting a duplicate charge is categorized as approve.
```

*Step 4: publish it where it is needed.* Support staff work in claude.ai, and a ticketing integration calls the Claude API. Custom Skills do not sync across surfaces, so a claude.ai upload has to be followed by a separate upload to the API. Starting with the API would not save a step, since API uploads are unavailable on claude.ai. A copy for Claude Code would be a third item to manage, stored on the filesystem.